`mcp.NewBetaTools(tools, session)` is the Go SDK's client-side helper for turning Model Context Protocol (MCP) tools into Claude API tools for `client.Beta.Messages.NewToolRunner()`. Three other helpers sit beside it: `mcp.ToMessage(message)` for a prompt message, `mcp.ResourceToBlock(resource)` for a Claude API content block, and `mcp.ResourceToFile(resource)` for a file object to upload. All four live in the Anthropic Go SDK's `mcp` subpackage, which builds on the MCP Go SDK and serves programs that manage their own MCP connection. Fetch it with:

```bash
go get github.com/anthropics/anthropic-sdk-go/v2/mcp
```